The callback is the handoff point in Sign in with Claude, Claude Platform's beta sign-in flow. Before it, the browser does the traveling: it clicks your button, follows the redirect, signs in and approves at `auth.claude.com`, and then delivers the code, `state` and `iss` to your back end. After it, your back end takes over. It checks `state` and `iss`, sends the code and the PKCE code verifier to `auth.claude.com`, gets an ID token in reply, validates the token, and creates or links the account.